`/legal-clinic:status court` is the mode of the legal-clinic `status` skill, in Anthropic's claude-for-legal repository, that drafts a formal status report for a judge or clerk in caption format per local rules. Under the skill's supervision routing, this court-ready report is always flagged if the clinic's formal review queue is enabled. The reason the skill gives is that the document is a court filing.